**Keeping the chat alive while the heavy work runs**

Wedding planners using a scheduling assistant complain that it goes silent while comparing dozens of venue brochures. They also want to start a caterer comparison before the venue job finishes.

Workflow runs in Claude Managed Agents (beta, header `managed-agents-2026-04-01`) fit both complaints. A workflow is a program that the agent writes to run many agents and combine their results. The server executes it in the background as one workflow run, and a session can have several runs open at the same time, so venues and caterers can each have a run. While a run is going, the agent that the session runs can keep working, or it can end its turn. It can also check on the run, for instance when a planner asks how the venue comparison is going. The developer enables this with `workflows` in the agent's `multiagent` block.